Brand guidelines generated without a working folder cannot be saved to a file, so they exist only in the conversation and do not persist to future sessions. Tribe AI's Brand Voice plugin for Claude Cowork therefore makes the folder check mandatory, ahead of reading any sources or processing arguments. If none is selected, Claude is instructed to stop, give that warning, and add: "Please select a working folder and re-run this command. If you'd like to proceed anyway, let me know." Work continues only after the user confirms. This check is the first step of `/brand-voice:generate-guidelines`.